**Why `zip=10001` stays a string under load in the MCP Inspector**

Digits passed on the command line are not necessarily sent as a number. Given `--tool-arg zip=10001`, a string-typed property receives `"10001"` during an MCP Inspector load test. The deciding factor is the tool's `inputSchema`, which types any `--tool-arg` value that has no placeholder (a token like `{{seq}}`) in it. Running with `--load` therefore treats such fixed values exactly as one ordinary `tools/call` would.